Rosa coordinates volunteers for a food bank, and every Monday she opens the team's Slack channel, tags Claude, and types the same request for a status update. Some weeks she forgets, and nobody gets one.

Claude Tag can take this on as standing work, which it calls a routine. A routine is a job that runs on a schedule, such as watching a channel, following a pull request, or posting status updates. Rosa can give Claude standing work from any channel it's in. She describes the schedule and the task once, in the channel where it should run:

```text
@Claude every Monday at 9am Pacific, post a summary of open threads in this channel and anything that looks like it's waiting on someone.
```

She names Pacific time because Claude Tag schedules run in UTC.